**`alertsOutputSchema`**

`alertsOutputSchema` is the zod output schema of the `get_alerts` tool in the example Model Context Protocol (MCP) weather server, written with the TypeScript MCP SDK 2.0.0 or higher. It describes an object with one key, `alerts`, an array of active alerts that is empty when there are none. Each alert has five string fields.

```typescript
const alertsOutputSchema = z.object({
  alerts: z
    .array(
      z.object({
        event: z.string().describe("The kind of weather event"),
        area: z.string().describe("The area the alert covers"),
        severity: z.string().describe("How severe the event is"),
        description: z.string().describe("What is happening"),
        instructions: z.string().describe("What people in the area should do"),
      }),
    )
    .describe("Active alerts, empty if there are none"),
});
```